**Q: We run large nightly jobs through Claude Message Batches. Is there a way to have Anthropic's servers automatically reroute a declined request to a backup model inside the batch?**

There isn't. Server-side fallback, where the platform itself passes a refused request to another model, is not available for batches, so the retry is your code's job. After the batch has ended, read its results and collect the requests that a safety classifier declined. Those have the result type `succeeded` and the stop reason `refusal`. Then send the collected requests to a different model, for example `claude-opus-4-8`. A second batch works for this: in the Python SDK, pass your list of rebuilt requests to `client.messages.batches.create(requests=retries)`.